A signed file on downloads.claude.ai is where Claude Code has loaded model settings from since version 2.1.311 when it runs on any of four providers: Bedrock, Mantle, Vertex or Foundry. Users on those providers who do not want model settings loaded from that file have an off switch, which is this variable:

```
CLAUDE_CODE_MODEL_CATALOG=off
```